To have SIGTERM and SIGINT stop an SDK-based self-hosted worker cleanly in Claude Managed Agents (beta), you connect the cancellation yourself, because `EnvironmentWorker` registers no handlers for signals. Suppose the worker lives inside a webhook server: the signals belong to that server, so trigger the cancellation from the server's own shutdown hook and leave its signal handling alone. When the worker is instead a process of its own, write a signal handler that cancels it.